Unattended Terraform jobs, such as a GitHub Actions workflow that applies Managed Agents configuration on the Claude API, call for a different credential than a developer's terminal does. With the beta `anthropics/anthropic` provider, a person at a terminal signs in with `ant auth login`, and an API key is only a fallback. The pipeline should authenticate through a Workload Identity Federation profile, and the environment variable that picks it is `ANTHROPIC_PROFILE`.